**Required shape of `updatedToolOutput` for `REPL`**

The `updatedToolOutput` object that a Claude Code `PostToolUse` hook returns for `REPL` has type rules. `REPL` is the tool that runs Claude's JavaScript in the experimental Code Mode feature. Return `code`, `stdout`, and `stderr` as strings. Return `error` as a string, or omit it. If the hook breaks this shape, Claude can get the unredacted output. A valid copy with `error` omitted looks like this:

```json
{
  "code": "(await $`cat notes.txt`.text())",
  "result": "deploy token: REDACTED",
  "stdout": "",
  "stderr": "",
  "toolsUsed": ["Bash"]
}
```